**Can we keep MCP tool search while `CLAUDE_CODE_DISABLE_EXPERIMENTAL_BETAS` is set? We have teams on different connections.**

On Claude Code v2.1.227 or later, your organization can keep it on through managed settings, but the result depends on the connection. On a direct connection without the HIPAA configuration, or through a gateway set with `ANTHROPIC_BASE_URL`, Claude Code continues to send the tool-search beta header, `defer_loading` tool fields and `tool_reference` blocks.

The override does nothing for teams on a cloud provider or signed in through a Claude apps gateway. It also does nothing in a session that gets the HIPAA configuration, where tool search remains off.